**What shape does an image take when a tool hands it to Claude?**

*I have base64 PNG data from a screenshot function and a `betaZodTool` in the Anthropic TypeScript SDK. What should `run` return?*

Return an array containing an image block with a base64 source. `run` can be async, so it can await the capture:

```typescript
import { betaZodTool } from "@anthropic-ai/sdk/helpers/beta/zod";
import { z } from "zod";

const screenshotTool = betaZodTool({
  name: "take_screenshot",
  inputSchema: z.object({ url: z.string() }),
  description: "Take a screenshot of a webpage",
  run: async (input) => {
    const result = await takeScreenshot(input.url);
    return [
      {
        type: "image",
        source: { type: "base64", data: result.screenshot, media_type: "image/png" }
      }
    ];
  }
});
```

`takeScreenshot` is your own function. Images must be returned, not thrown: a `ToolError` takes only a string or text blocks.